**How far a telemetry destination reaches on Claude Platform on AWS**

Every workspace in an organization, in every region, is a possible source for a single telemetry destination on Claude Platform on AWS. The right to set up or modify a destination is therefore a matter of trust over all of that telemetry, rather than one workspace's share. Two AWS IAM actions in the `aws-external-anthropic` namespace carry that right and should go only to such trusted principals: `CreateAccountTelemetryDestination` and `UpdateAccountTelemetryDestination`.